When Claude should respond to something that occurs away from the terminal, such as an incoming webhook, an alert or a chat message, that event has to be pushed into the Claude Code session. The Claude Code feature for this is the channel, which is built as an MCP server. The feature is at the research preview stage, and on Team and Enterprise plans the organization has to turn it on explicitly.